`dontAsk` is a Claude Code permission mode, a setting that controls which actions Claude can take without asking first. In this mode, Claude Code automatically denies every tool call that would otherwise show you a permission prompt. One exception involves mods: a mod you installed can still approve some of those calls. Don't count on `dontAsk` to stop a tool call that a mod makes itself.